**Giving one instruction to both Claude and the classifier**

Say you want "never force push" to guide Claude and also the classifier that reviews tool calls in Claude Code's auto mode. Placement matters, because the CLAUDE.md content the classifier sees is what loaded at launch. On-demand files, including path-scoped rules and CLAUDE.md files in subdirectories of the working directory, don't join that content once they load. The file that reaches both is your project-root CLAUDE.md.